**Helix GenoSphere: a clinico-genomic dataset inside Claude**

Helix GenoSphere is a plugin listed in the Claude marketplace. Its tagline reads "Query human genomics & longitudinal clinical data", and it brings the Helix GenoSphere™ dataset directly into Claude so that users can ask questions of it there.

The listing describes Helix GenoSphere™ as a growing research clinico-genomic dataset. "Clinico-genomic" means that the dataset joins two kinds of information about the same people: genetic data and clinical data. On the genetic side, the listing counts more than 500,000 exome-sequenced participants. The exome is the protein-coding portion of the genome. On the clinical side, those participants have linked longitudinal EHR data. EHR stands for electronic health record, and "longitudinal" means that the records follow a person over time. Because the listing calls the dataset growing, the figure of more than 500,000 participants describes a collection whose size is still increasing.

Three privacy measures apply to what the plugin returns, according to the listing. All responses are aggregated, which means that they summarize groups of participants. All responses are also statistically de-identified. Small groups are suppressed, and the listing gives the purpose of this as protecting participant privacy. A user of the Helix GenoSphere plugin therefore works with summary results drawn from the exome and health record data, and results for small groups of participants are withheld.